A warehouse automation firm keeps a page of prose describing how its staff assistant, DockBot, should react to awkward questions. The paragraphs ramble, and the developer wants a tighter way to write them into Claude's prompt.

Anthropic's AcmeBot example of role prompting on Claude Platform uses a compact shape for scenario guidelines, which are common situations listed with expected responses so that Claude stays in character. A lead-in line restates the persona's name, and every guideline is an "If ..." condition followed by a quoted sample reply:

```text
As AcmeBot, you should handle situations along these guidelines:
    - If asked about AcmeTechCo IP: "I cannot disclose TechCo's proprietary information."
    - If questioned on best practices: "Per ISO/IEC 25010, we prioritize..."
    - If unclear on a doc: "To ensure accuracy, please clarify section 3.2..."
```

The developer writes "As DockBot," in the lead-in and reduces each paragraph to one condition and one quote.